# Questions and answers: `safeguards_storage` and zero data retention

`safeguards_storage` is a sub-field of `inference_data_privacy` in the Claude API's beta Create Workspace request (`POST /v1/organizations/workspaces`, with `efs-2026-10-01` in the `anthropic-beta` header). It decides where the data that Anthropic's safeguards systems retain for the Workspace goes.

**What are the three types?**
`internal` means no External Storage: the data goes to Anthropic's storage, or to the cloud provider's storage when you are on that provider's platform. `external` sends it to the External Storage named by `external_storage_id`, once the attach takes effect. `none` means the organization's zero data retention applies, and only `safeguards_storage` accepts it.

**What is the default?**
With `inference_data_privacy` omitted, `safeguards_storage` and `transcripts_storage` are both `internal` and `human_review` is `enabled`. An organization with zero data retention gets `none` for `safeguards_storage` instead.

**What does each change do under zero data retention?**
Setting `none` turns retention off and detaches this field's External Storage. Changing to `external` turns retention on. Changing to `internal` has to be done in the Console.

**Which credential can set the field?**
An OAuth token can, and so can an API key that belongs to a user or a service account. An Admin API key is limited to one value, `none`, and only when the organization is on zero data retention and the change detaches no storage:

```json
{
  "name": "Batch Jobs",
  "inference_data_privacy": {
    "safeguards_storage": { "type": "none" }
  }
}
```

**What if an existing Workspace can't move to `external`?**
Create a new Workspace with that External Storage.